**The V2 resume pattern, step by step**

The resume pattern of the TypeScript Agent SDK's V2 session API, included through 0.2.x and removed in 0.3.142, has two phases. First, `unstable_v2_createSession` creates a session, `session.send()` dispatches a message, the loop over `session.stream()` stores `msg.session_id`, and `session.close()` ends the session. Later, the stored ID goes to `unstable_v2_resumeSession`.

```typescript
const session = unstable_v2_createSession({ model: "claude-opus-4-7" });
await session.send("Remember this number: 42");

let sessionId: string | undefined;
for await (const msg of session.stream()) {
  sessionId = msg.session_id;
}
session.close();

// Later
await using resumedSession = unstable_v2_resumeSession(sessionId!, {
  model: "claude-opus-4-7"
});
```